**Runbook: four alerts for Claude agents in production**

**Alert 1: cache read share below 80%.**
This is the portion of input tokens that an agent loop reads from the prompt cache. Below about 80%, assume something is breaking the cache and look for it. For comparison, a full day of real traffic showed a median of 84%, with the best tenth of loops at 94% or higher regardless of whether they did coding. A well-built loop deep in a task pays full price on less than 1% of its input.

**Alert 2: Claude Haiku 5.5 prompt approaching 100,000 tokens (Messages API).**
Include cache reads and cache writes in the count. Beyond 100,000, the price of every token in the request rises fivefold, and that covers output too. Compact the conversation between tasks before it gets there. If the agent uses compaction at a token threshold, check `trigger`: the default of 150,000 is past the line, and the value belongs a little below 100,000 minus the prompt's largest growth between requests.

**Alert 3: attempts ending with `stop_reason: max_tokens`.**
The output cap is cutting attempts short. Set `max_tokens` to 64,000. Anthropic's internal, directional tests saw no rise in cost per solved task, and only 7 turns out of about 18,000 needed more room.

**Alert 4: a handful of runs account for much of the spend.**
Give each Claude Managed Agents session a budget, remembering that the amount is in cents ("500" is $5). Also confirm that a workspace spend limit is in place. That limit is the backstop for every cost lever on Claude Platform.